Some legal work happens while counsel is working a matter, and some changes arrive while nobody is watching. Anthropic's `corporate-legal` plugin, part of the claude-for-legal repository, handles these two cases with two mechanisms. For hands-on work it offers interactive commands, such as `/corporate-legal:written-consent`, which do nothing until the user calls them. For developments that occur in the background it uses scheduled agents, which run on their own cadence without being invoked.